`{"type": "clear_tool_uses_20250919"}` is a complete context edit on the Claude API. It enables tool result clearing, which removes the oldest tool results as context grows, and it leaves all other configuration options at their default values. In Python, the edit goes into `context_management`, and the context editing beta is named in `betas`:

```python
response = client.beta.messages.create(
    model="claude-opus-5-6",
    max_tokens=4096,
    messages=[{"role": "user", "content": "Search for recent developments in AI"}],
    tools=[{"type": "web_search_20250305", "name": "web_search"}],
    betas=["context-management-2025-06-27"],
    context_management={"edits": [{"type": "clear_tool_uses_20250919"}]},
)
```